**Q: How do I get a sponsor for my MCP SEP, and should I set the status to Draft myself?**

You ask for one and then wait, and the status change is the sponsor's job. Under SEP-1850, accepted on 2025-11-28, the author of a Model Context Protocol (MCP) proposal, or SEP, opens the pull request and requests a sponsor from the Maintainers list by tagging potential sponsors found in `MAINTAINERS.md` in the specification repository.

A sponsor is a Core Maintainer or Maintainer who champions the SEP through review. When one of them agrees, that person assigns themselves and updates the status to `Draft`. If no sponsor is found within six months, Core Maintainers may close the pull request and mark the SEP as `dormant`.